The environment key is the credential that a self-hosted Claude Managed Agents (beta) worker authenticates with. In a Python always-on worker it appears in two places: `AsyncAnthropic` receives it as `auth_token`, and `EnvironmentWorker` receives the identical value as `environment_key`. The key is read from `ANTHROPIC_ENVIRONMENT_KEY`, and the environment's ID from `ANTHROPIC_ENVIRONMENT_ID`.

```python
environment_key = os.environ["ANTHROPIC_ENVIRONMENT_KEY"]
environment_id = os.environ["ANTHROPIC_ENVIRONMENT_ID"]
async with AsyncAnthropic(auth_token=environment_key) as client:
    worker = EnvironmentWorker(
        client,
        environment_id=environment_id,
        environment_key=environment_key,
        workdir="/workspace",
    )
```